Showing a Claude Enterprise administrator which roles a group holds draws on two kinds of RBAC (role-based access control) response from Anthropic's organization endpoints, and both changed with API version `2026-10-21`. Group create, list, retrieve and update responses no longer contain `roles`, while role list and retrieve responses no longer contain `name`; neither omission raises an error. On this version, which newer SDK and `ant` CLI releases send by default, the values come from `role_ids` and `display_name` respectively.